**Q: In TypeScript, I need to tie a subagent's messages to its task events, ideally with an ID that survives a resume. Is there one?**

Yes: `agent_id`, which requires TypeScript Agent SDK v0.3.292 or later. Each assistant and user message that a subagent produces carries this field. Its value is the `task_id` on that subagent's task events, such as `task_started`, so you can join the two directly. The `agent_id` also stays the same when you resume the subagent, meaning when you continue it from where it left off. Inside a `query()` loop:

```typescript
const msg = message as any;
if (msg.parent_tool_use_id && msg.agent_id) {
  console.log(`  agent_id: ${msg.agent_id}`);
}
```